**Q: I'm testing a plugin catalog from a local folder, and `claude plugin marketplace add` fails with something about the 'anthropics' organization. Why would a local directory need GitHub?**

The trouble is the name you gave the marketplace. Claude Code reserves some names, such as `claude-community`, for official Anthropic marketplaces. `claude plugin marketplace add` refuses a reserved name when the source isn't an `anthropics` GitHub repository, and it prints `Failed to add marketplace:` followed by a sentence saying the name is reserved.

For a source other than GitHub or Git, such as your local directory, that sentence ends with:

```text
can only be used with GitHub sources from the 'anthropics' organization
```

Give your marketplace a name that isn't reserved. Only repositories from `github.com/anthropics/` can use the reserved ones.